Internal codes like `CC-4410` can follow Claude spend into Claude Enterprise reports. Put a label on each claude.ai project, for instance `cost_code` with the value `CC-4410`, and reports then group usage and cost by that label. Software that your organization runs can apply these labels by calling the Admin API. Claude Enterprise calls such a label a project tag, and the capability is currently a beta.